**Q: My plan is to save the Jira & Confluence connector in Claude Tag now and switch it on for the engineering channel later. It stays off until I enable it somewhere, correct?**

Not if it's the first credential for that service. The first credential you add for a service, such as Jira & Confluence, from Claude Tag's **Claude's connectors** tab is on in every workspace and channel as soon as you save it. Once you click **Connect**, Claude can use it to read Confluence pages and update Jira issues in all of those places, within what the Atlassian account can access.

If you want narrower reach, such as only the engineering channel, look into where a new connector applies before you save it, rather than saving first.